A cURL call to Claude Models on Google Cloud (Google managed) needs Google Cloud credentials for the calling identity, and the gcloud CLI can provide a token. The order matters: first sign the CLI in with `gcloud init` or `gcloud auth login`, because the token command draws on that CLI login. Then obtain the token with `gcloud auth print-access-token`.

```bash
gcloud init
gcloud auth print-access-token
```